**An ID token from last week says nothing about today**

A person who signed in days ago may no longer have access, and the ID token from that sign-in can't show it. An app built on signing in with Claude (beta) handles this by obtaining an up-to-date ID token. The mechanism is a refresh: the app makes a token request, puts its latest refresh token in the `refresh_token` parameter, and sets `grant_type` to `refresh_token`.